A headline such as "Q3 Results Analysis" leaves out both the company and any view, "Company Reports Earnings" states the obvious without analysis, and "Nike Quarterly Update" is generic and offers no takeaway. A stronger version identifies the company and quarter, the main driver, and a rating action or price target (PT), as in "Tesla Q3'24: Cybertruck Ramp Ahead of Plan - Raising Estimates, PT to $285". These contrasting examples come from best-practices.md in Anthropic's earnings-analysis skill, part of the earnings-reviewer plugin in anthropics/financial-services.